**Who sees what you add to Claude Code**

On his second week at a logistics company, Darius wrote a handy deployment workflow for Claude Code and was surprised that a teammate didn't have it. Meanwhile, he had instructions and tools available that he never set up himself.

Claude Code features come from three levels. Personal features apply only to you. Project features are shared with your team through the repository. Organization features come from your administrators. Darius saved his workflow as a personal skill, so sharing it means making it a project skill in the repository. The extras he found came from the project or the organization.

The same feature can exist in two places, such as a personal and a project `deploy` skill. What Claude Code uses then depends on the feature type: CLAUDE.md files and hooks all apply, while among same-named skills, subagents, or MCP servers only one applies.